Before linking her bank account to an AI assistant, a retired seamstress in Belo Horizonte asks her grandson a direct question: could it send a payment or alter something in her account? For Belvo MCP, a connector in the Claude marketplace that lets Claude use a person's own financial information, Belvo's listing answers no. It states: "Secure access: Belvo reads your data and can refresh your connections, but never moves money or changes your accounts." By Belvo's description, the connector does two things, reading her data and refreshing the connections to the sources she has linked. Two other things it never does, according to Belvo: move money or change her accounts. She can ask Claude about her finances through Belvo, but any payment she wants to make has to be made some other way.